**What scopes exist for Zoom Phone billing accounts? Is there one for making changes?**

The Billing Account group under Zoom Phone, as listed in the Zoom plugin's granular OAuth scopes reference in `anthropics/knowledge-work-plugins`, is read-only. It has two endpoints, both using the `read` action, and no write, update or delete scope appears there.

"Get billing account details" uses `phone:read:billing_account:admin` or `phone:read:billing_account:master`. "List billing accounts" uses `phone:read:list_billing_accounts:admin` or `phone:read:list_billing_accounts:master`. Neither endpoint has a variant without a suffix.